A translation platform keeps a spreadsheet of the client companies that passed its eligibility check for zero data retention (ZDR). Nothing in that spreadsheet reaches Anthropic. To save effort, a developer proposes one shared identity on Claude Platform for all the approved clients.

Anthropic learns of eligibility through a mark on a user profile, the record created for an end customer and used to attribute requests to them. The developer updates the client's profile with `POST /v1/user_profiles/{id}`, using the `platform-efs-attestation-2026-11-05` beta, to mark them eligible. From then on, every request made for that client carries the profile's ID, which looks like `uprof_011CZkZCu8hGbp5mYRQgUmz9`.

The shared identity won't do. A mark applies solely to the end customer who was checked, so a marked profile must never be reused for another company. Each approved client needs a profile and a mark of its own.